**After the rollout, is file copying set-and-forget?**

*The Helm upgrade went through on our self-hosted Claude Managed Agents cluster (Kubernetes sandboxes). I'm about to tell the team that all sessions have file copying now and close the ticket.*

Two corrections before you send that. Sessions that already have a sandbox don't get copying, so anyone who wants it needs to start a new session.

There's also recurring work. `cma-filesync` is the image for the extra container that copies files in and out of each sandbox pod, and sandbox pods can't start without it. At each upgrade, build it again from the new release's archive, in that archive's top directory:

```bash
docker buildx build --platform "$PLATFORM" -f kubernetes/filesync/Dockerfile -t "$REGISTRY/cma-filesync:$TAG" --push .
```